Gabriel automates operations for a chain of bike shops. His setup script must add a cert beneath a parent resource on Claude Platform and then report every cert that the parent has. So far he pastes two nearly identical curl lines.

The parent is a tunnel, and the Anthropic Python SDK handles its certificates in beta at `client.beta.tunnels.certificates`. The lines looked alike because both operations use the path /v1/tunnels/{tunnel_id}/certificates and differ in HTTP method. `create(tunnel_id, **params)` sends POST and returns a `BetaTunnelCertificate`. `list(tunnel_id, **params)` sends GET and returns a `SyncPageCursor[BetaTunnelCertificate]`, the SDK's page type holding those certificate objects.

```python
# client: Anthropic Python SDK client
cert = client.beta.tunnels.certificates.create(tunnel_id, **create_params)
page = client.beta.tunnels.certificates.list(tunnel_id, **list_params)
```

For these two methods, Gabriel gives `tunnel_id` as the first argument.